**We already run a service management tool, a project tracker and team chat. What changes about `/change-request` in Anthropic's Operations plugin if I hook those up?**

The change-request skill (repository anthropics/knowledge-work-plugins) does more for each tool that is connected. With an ITSM (IT service management) tool, written `~~ITSM` in the skill, it creates the change request ticket automatically and pulls the change advisory board schedule and approval workflows. With a `~~project tracker`, it links to related implementation tasks and dependencies and tracks change progress against milestones. With a `~~chat` tool, it drafts stakeholder notifications for the communication plan and posts change updates to the relevant team channels. Without connectors, the command works standalone from the context and details you provide.